**Q: I just installed the ip-legal plugin from Anthropic's claude-for-legal repo. What does the setup interview want to know about geography?**

Part 2 of the plugin's cold-start-interview skill, titled "Jurisdiction footprint," covers it and is budgeted at 1-2 minutes. It has three subquestions: where your marks are registered, where your patents are granted, and where you enforce. The skill tells Claude to put all three to you in one batch. If you practice only one IP area, Claude is told to ask only the subquestion relevant to that area. The cold-start interview is the onboarding conversation that writes your practice profile, the document describing how your IP practice works.